**Export size with `claudeAiImport.exportEnabled`**

Exports under `claudeAiImport.exportEnabled` lost their 100 MB limits on project files, attached files and output files in Claude Desktop v6.6395.0 (2026-11-17), a change for third-party deployments. An export can hold up to 20 GB of files, which is the most an import accepts. The release also changed how unreadable items are handled: a file or sub-folder that can't be read no longer leaves out all of a project's files.